**Our Claude-generated legal summaries will be read by business staff with no legal training, and some cover disputes with two sides. What should I check for?**

Two success criteria for legal summarization with Claude address your situation. The first is readability: the text should be clear and easy to understand. Because your readers are not legal experts, the summaries should also leave out legal jargon that could confuse them. That jargon condition applies specifically to non-expert audiences.

The second is bias and fairness. A summary should depict the legal arguments and positions in an unbiased and fair way, so for a two-sided dispute, check that neither party's position is slanted in the retelling.